**Q: Our self-hosted Claude Managed Agents sandboxes already run on Kubernetes. Do we need another cluster for a second environment?**

No. One release of the `cma-sandboxes` Helm chart holds the sandboxes of one environment in a namespace of its own, so a second environment goes into a second namespace on the same cluster. Label the new namespace the same way as the first. Give it its own Secret and its own certificate, whose name is that namespace's Service address. Then run a second `helm install` into it, using the same settings file as the first release.

EKS has one extra rule: leave `runtimeClass.create` out of the shared settings file, and pass `--set runtimeClass.create=false` on the second release's `helm install` and on each `helm upgrade` of that release.